`cache_control.ttl` governs how long a Claude API prompt cache entry lives; TTL stands for time-to-live. The property is optional. A block marked `{ type: "ephemeral" }` with no `ttl` gets the default of 5 minutes, and a block that adds `ttl: "1h"` gets 1 hour. In the TypeScript SDK, the longer lifetime on a system prompt block is written this way:

```typescript
system: [
  {
    type: "text",
    text: "You answer questions about this employee handbook...",
    cache_control: { type: "ephemeral", ttl: "1h" }, // 1 hour TTL
  },
],
```